# Single Choice and Multi-Select in AskUserQuestion: A Comparison

In a Claude Code slash command, an AskUserQuestion question can set `multiSelect: true` to let the user choose several options at once. Examples from the command-development skill in Anthropic's plugin-dev plugin (repository anthropics/claude-plugins-official) show where the setting appears and where it does not.

| Question | Options | Sets `multiSelect: true`? |
|---|---|---|
| Feature selection template | Authentication, Authorization, Rate Limiting, Caching | Yes |
| Environment template | Development, Staging, Production | No |
| Priority template | Critical, High, Medium, Low | No |
| Scope template | Current file, Current directory, Entire project | No |
| Swarm "Coordination" | Team Leader, Collaborative, Autonomous | No |
| Swarm "Dependencies" | Previously defined agents, No dependencies | Yes |

The first four rows are the skill's common template patterns, and among them feature selection alone allows multiple picks.

The last two rows come from the multi-agent-swarm plugin's launch command. Its coordination question offers three modes for the swarm: under Team Leader one agent coordinates the others, under Collaborative the agents coordinate as peers, and under Autonomous they work independently with minimal coordination.

In that command's Guided mode, Claude is told to loop over agents 1 through the chosen count and ask four questions each time. Three have no multi-select setting: the agent name (suggestions include auth-agent, api-agent, ui-agent and db-agent), the task type (Authentication, API Endpoints, UI Components, Database, Testing or Documentation), and the PR base branch (main, staging or develop). The remaining question, on dependencies, does set it, and its list is assembled from earlier answers:

```markdown
Question: "What does [agent-name] depend on?"
Header: "Dependencies"
multiSelect: true
Options:
  - [List of previously defined agents]
  - No dependencies
```